**`domain_already_exists` on an add request needs no new entry**

For a request that adds a domain entry, `domain_already_exists` means the effect you wanted is already covered. The Bundle holds an entry with the same `match` and `action`, and that entry does what yours would have done. Read its ID from `error.details.domain_id` and use it. The Claude Tag API, which returns this code with status `409`, is a beta feature for Claude Enterprise organizations only.